A short-lived token issued per device can stand in for both a bundled API key and a proxy server. Anthropic grants such a token once an installation shows that it is an authentic, untampered build of the registered app, and the resulting Claude usage is charged to your workspace. The arrangement holds only for apps that send requests to the Claude API at `api.anthropic.com`. The proof comes from Apple's App Attest service, which the beta Claude for Foundation Models Swift package selects through the `.appAttest` authentication mode.